**Keeping an Apple Note short and readable on a phone**

Ben coaches a youth soccer team and wants Claude to save a tournament checklist that he can scan on his phone at the field. He worries about getting a long block of text with no spacing.

Apple Notes may need a different structure than a normal file output, so it helps to give formatting instructions when Claude for Desktop on a Mac writes through the "Read and Write Apple Notes" extension. Three requests improve the result: HTML breaks for spacing between lines and sections, abbreviations to keep the note brief, and priority for quick-reference information so that the content is easy to view on mobile.

Ben adds this to his prompt: "To ensure correct formatting in my notes, use HTML tags to create natural line breaks. Use abbreviations and concise language so the note isn't overly long." He also asks Claude to prioritize quick-reference details.